Contractors at a ski-rental marketplace may view where Claude's telemetry is exported but should not alter it. The developer denied every permission starting with "Create", "Update" or "Delete", and a contractor still detached a workspace from an export target.

On Claude Platform on AWS, denying only `aws-external-anthropic:Create*`, `Update*` or `Delete*` still allows adding and removing workspaces on a telemetry destination. Six AWS IAM actions cover the write routes under `/v1/organizations/telemetry_destinations`, and blocking all writes means denying all six:

```text
CreateAccountTelemetryDestination
UpdateAccountTelemetryDestination
DeleteAccountTelemetryDestination
TestAccountTelemetryDestination
AddTelemetryDestinationWorkspace
RemoveTelemetryDestinationWorkspace
```

The first four are account-scoped, so a workspace ARN on them has no effect and the statement uses `Resource: "*"`. The last two apply to the workspace in the route, and only on a destination whose **Workspaces** option is **Selected**.